A platform engineer named Devon is planning to run Claude's Slack work on infrastructure that his own team operates. He also wants Claude to sign in to the company's Google Cloud project under the organization's identity, and he asks whether both can go into one plan.

They can't be combined. Signing in that way uses Federated agent access in Claude Tag, the feature that connects Claude to gateways, AWS roles, Google Cloud identities, and authorization servers. These federated connections need an Anthropic-hosted environment, and Claude can't use them in a self-hosted environment.

For work that depends on the Google Cloud identity, Devon should plan on an Anthropic-hosted environment and have people ask Claude in Slack channels, where it acts under the organization's agent identity. The same requirement holds for a gateway, an AWS role, or an authorization server.